**Anything to sort out on the AWS account before our first request to Claude Opus 5.6 on `bedrock-runtime`?**

Yes, the data retention requirement. Claude Opus 5.6 is a Covered Model, and you must meet that requirement before calling one on Amazon Bedrock. Covered Models require 30-day data retention unless you qualify for zero data retention.

Until Anthropic or AWS confirms zero data retention for your account, Claude Opus 5.6 runs only in a mode that retains prompts and responses, such as `aws_review`. With retention off and no confirmation, Bedrock rejects requests to the model. To turn on 30-day retention, follow the instructions on the model's card in AWS's Anthropic model cards. AWS GovCloud (US) differs: there the model is available only with zero data retention, to customers eligible for Enterprise Frontier Safeguards.